Moving faster on AI while keeping control was the benefit one security executive attributed to Claude Enterprise's inline data loss prevention. The feature, he said, "lets us safely move faster on AI without giving up control," and he described it as "a checkpoint to inspect what's flowing to Claude in real time, before the model ever sees it." The speaker was Bandwidth's Vice President of Information Security, Andrew Grimmett, quoted by Anthropic on August 5, 2026 about inference hooks.